A member can depart an organization while projects, skills, plugins or chats they shared are still shared, and when those shares are kept the Compliance API activity feed logs `org_user_shares_retained`. That type covers a member who left as well as one who was removed. The departure itself is named by how it happened: a user who removes themselves produces `org_user_left`, and a user who is removed from the organization produces `org_user_deleted`. These values work in `activity_types[]` on `GET /v1/compliance/activities`.